One student in an immigration clinic seems to be drowning while another has a light load, and the supervising attorney, Mariela Fuentes, suspects some dates belong to nobody since a student dropped out.

The report produced by the /deadlines skill in the legal-clinic plugin (anthropics/claude-for-legal) addresses both worries. A table by owner student shows workload distribution with these columns:

```markdown
| Student | Overdue | Next 7d | Next 14d | Total active |
|---|---|---|---|---|
```

The same table appears again grouped by practice area, so Mariela can compare, say, housing against immigration. A final part lists unassigned deadlines and flags any active deadline with no `owner_student`, the field naming the responsible student. Those flagged entries are the orphaned dates she was worried about.